# The top-level state of a Managed Agents session on Amazon Bedrock

Creating a session with the beta Managed Agents API on Amazon Bedrock returns a `BetaManagedAgentsBedrockSession` object. Apart from the agent and its resources, a few fields describe the session's state, its consumption and its setup.

`status` gives the current status and takes four values: `"rescheduling"`, `"running"`, `"idle"` and `"terminated"`.

Measurements are split across two fields. `stats` holds timing statistics, while `usage` holds cumulative token usage for the session. An excerpt from a sample response shows both:

```json
{
  "status": "idle",
  "title": "Claim 2291",
  "working_directory": "/mnt/workspace",
  "stats": {"active_seconds": 0, "duration_seconds": 0},
  "usage": {
    "active_seconds": 0,
    "cache_creation": {
      "ephemeral_1h_input_tokens": 0,
      "ephemeral_5m_input_tokens": 0
    },
    "cache_read_input_tokens": 0,
    "input_tokens": 0,
    "list_cost": {"amount": "2500", "currency": "USD"},
    "output_tokens": 0,
    "server_tool_use": {"web_fetch_requests": 0, "web_search_requests": 3}
  }
}
```

Within `usage`, input, output and cache-read tokens are plain counts. Cache creation is an object with two counts, `list_cost` pairs an `amount` string with a `currency`, and `server_tool_use` counts web fetch and web search requests.

`working_directory` is the absolute path in the sandbox at which the session's built-in tools start. The request behind this sample did not set one, and the response shows the default, `/mnt/workspace`.

Null has a different meaning in two fields. A null `title` is ordinary: the human-readable name is null until someone sets it. A null `execution_identity`, the field naming the IAM role that the session runs as, is the exception. It occurs only when a session was stored without a role, and no request is able to create a session of that kind.